A sales operations engineer schedules customer calls from a script and keeps finding that nobody pressed record. He wants Zoom to record each call to its cloud from the moment the meeting is created.

The Zoom plugin's Meeting SDK bot guide for Linux handles this through the Zoom REST API. The meeting is created with a POST to `https://api.zoom.us/v2/users/{userId}/meetings`, authorized by a bearer access token, and the JSON body sets `auto_recording` to `cloud` inside `settings`:

```bash
curl -X POST "https://api.zoom.us/v2/users/{userId}/meetings" \
  -H "Authorization: Bearer YOUR_ACCESS_TOKEN" \
  -H "Content-Type: application/json" \
  -d '{
    "topic": "Bot Recorded Meeting",
    "type": 2,
    "start_time": "2026-03-06T18:00:00Z",
    "settings": {
      "auto_recording": "cloud"
    }
  }'
```

The guide presents this setting as the route to Zoom-managed cloud recording, as opposed to a bot capturing raw media. After creating the meeting, the integration subscribes to `recording.completed` and downloads the assets through the recordings APIs.